# Worked Example: An intent.md for Claims Status Self-Service

This example comes from Anthropic's AI-native SDLC playbook (Claude Academy), where `intent.md` is the Markdown proto-spec that kicks off software development. The originator is J. Ortiz from claims operations, whose problem is that customers phone the contact center to ask where their claim is.

An originator such as Ortiz begins by explaining the situation to Claude in everyday language, since nothing formal is required. Useful things to mention include who is affected, what cannot be done today, what better would look like, and what falls out of scope. Claude takes the analyst's role in the brainstorm and asks about scope, users, constraints and the meaning of success until the idea is concrete. The written result looks like this:

```markdown
# Intent: claims status self-service
Author: J. Ortiz (claims operations). Status: draft.
## Problem
Customers phone the contact center to ask where their claim is.
Handlers spend roughly a third of call time on status-only queries.
## Proposed outcome
Customers see claim status, next step and expected date in the portal.
## Affected users and systems
Claims handlers, portal team, claims-core API.
## Constraints
No new PII in the portal session. Existing authentication only.
## Open questions
Do third-party loss adjusters need access too?
```

A title and an author-and-status line come first, followed by five sections. Together they capture what is wanted, the reason for it and the constraints, all in the originator's own terms. A person can read the file as it stands, version control can track it, and the next stage can use it right away.

Two steps remain. Ortiz corrects whatever Claude got wrong in the draft, and the file is then committed to the shared intent home, the version-controlled location for these files. The commit adds author and timestamp to the record, and the product owner takes the idea from that point.